Three things resist rollback: a Compliance API that you can't disable on your own in that Claude Console organization, Access Transparency that can't be turned off after it starts, and retained copies of API requests and responses that later settings changes don't delete. All three are listed among the changes that come with getting access to Enterprise Frontier Safeguards, in beta on Claude Models on Google Cloud (Anthropic managed). Read them before accepting the terms, since acceptance affects more than the workspaces you intend to use.